**I grouped Claude usage by `model`, yet a few rows still have no model. Is that a bug? And how many breakdowns can I stack in one call?**

It isn't a bug. In the beta Usage and Cost Analytics API, a dimension inside a row's `group` object is `null` in two ordinary cases. One is that you didn't list it in `group_by[]`. The other is that you did list it, but the row has no value for it. Code execution usage is an example: its `model` is `null` even when you group by model.

As for stacking, `group_by[]` takes up to five dimensions. In this Python SDK call, which uses three, every other field in `group` comes back `null`:

```python
import anthropic

client = anthropic.Anthropic()

rows = client.beta.organization.analytics.usage.list(
    starting_at="2026-09-01T00:00:00Z",
    ending_at="2026-09-08T00:00:00Z",
    group_by=["model", "service_tier", "actor"],
)
```